**Briefing: the Usage and Cost Analytics API enters beta**

*What was announced.* Anthropic's Claude changelog entry of October 29, 2026 made the Usage and Cost Analytics API available in beta. The entry lists two account types, Enterprise and API.

*What the API reports.* It returns token usage and cost. One set of endpoints serves two kinds of customer: organizations on Claude Console and organizations on Claude Enterprise. A team that works with both kinds of organization can therefore read usage and cost for each from the same endpoints.

*What a request must include.* Calls to the beta need this header:

```
analytics-usage-cost-2026-08-24
```

*What happens to the older reports.* The same announcement moved two earlier sources of this data to legacy status:

- the Usage and Cost API
- the usage and cost report endpoints of the Claude Enterprise Analytics API

Legacy status did not end support. Anthropic said that all of these remain supported, and its docs show how to migrate from them to the new API. For the Claude Enterprise Analytics API, the legacy label was attached specifically to the endpoints that produce usage and cost reports.